Crew members of an international sailing-charter business post in one Slack channel in whatever language they speak, and the developer wants Claude to reply in kind.

The Claude Tag API (beta, Claude Enterprise organizations only) stores that instruction for Claude Tag, Claude's teammate role in Slack. This Python call needs a key with the `write:claude_tag` scope:

```python
import anthropic

client = anthropic.Anthropic()

channel = client.beta.organization.claude_tag.slack_channels.create(
    slack={"workspace_id": "T01ABCD2EFG", "channel_id": "C05HJKL6MNP"},
    settings={"instructions": "Answer in the language of the question."},
)

print(channel.id)
```

Both values under `slack` are Slack's own: the workspace ID, and the channel ID shown in the channel's details in Slack.

Check for existing configuration first. If the channel is already set up, the request replaces the settings it sends and keeps the others, so earlier `instructions` would be overwritten. The call also doesn't add Claude to the channel in Slack.